One delegation setting has two possible homes, depending on how a Claude Managed Agents (beta) agent is defined. In Python SDK code, it is an argument of the create call:

```python
agent = client.beta.agents.create(
    name="Contract Reviewer",
    model="claude-opus-5-6",
    system="You review contracts. When you're asked to review more than a few contracts, start a workflow run that reads them in parallel and combines the findings. Review one or two contracts yourself, without a run.",
    multiagent={"type": "multiagent_20261001", "workflows": {"type": "enabled"}},
)
```

When the agent is described in a file instead, the block keeps its content and moves to the top of that file. Its place is the YAML frontmatter of the `ant apply` agent file, under the key `multiagent`.